**My understanding is that a new Perseus Vault install encrypts its stored data without me turning anything on. Is that right?**

That is correct. Perseus Vault, the plugin that gives Claude durable memory across sessions, uses AES-256-GCM encryption at rest, meaning that the data is encrypted where it is stored. The encryption is enabled by default for fresh installations, so a brand-new install has it on from the start. Keep the condition in mind: the Claude marketplace listing ties that default specifically to fresh installations. The algorithm named for this protection is AES-256-GCM.